A language-learning app generates practice sentences with Claude Haiku 4.5, and its Messages API requests never mention reasoning at all. The developer swaps in `claude-sonnet-5-6`, sees no errors, and assumes the behavior is unchanged. Then she notices slower replies and more output tokens.

Leaving out the `thinking` field means different things on different models. On Claude Sonnet 4.6, Claude Sonnet 4.5, Claude Sonnet 4, and Claude Haiku 4.5, a request that omits it runs without thinking. On Claude Sonnet 5.6, the same request runs with thinking and returns no error, so a clean error log doesn't reveal the change. Thinking takes time and uses output tokens, which fits what she saw.

She can keep omitting the field. To minimize thinking on Claude Sonnet 5.6, she sets effort, the parameter that controls its amount, with `output_config={"effort": "low"}` in Python.